**`evaluate_and_display` helper (Python)**

`evaluate_and_display` is a Python helper from the Claude Cookbook contextual retrieval guide, dated September 13, 2024. It takes a vector database (either `VectorDB` or `ContextualVectorDB`), the path of a JSONL evaluation set, a list of k values and an optional display name. When `k_values` is omitted it uses `[5, 10, 20]`. The helper runs the evaluation at each k, prints a table of Pass@k rates (how often the correct chunk is in the top k results), and returns a dict mapping each k to its results.

```python
results = evaluate_and_display(
    base_db, "data/evaluation_set.jsonl", k_values=[5, 10, 20], db_name="Baseline RAG"
)
```